Any deadline that does not derive from an unambiguous federal rule receives a verification callout in the docket report, and low-confidence entries are set apart from the rest. Each deadline also comes with a `confidence` field and a `needs_verification` field. According to the README, these signals mark the least review a human should perform, not the most. They belong to `docket-watcher`, the court docket monitoring managed agent in Anthropic's anthropics/claude-for-legal repository.